**Why two Claude models can draw on one rate limit**

Claude API rate limits are assigned to groups. A rate limit group is a unit that owns one set of limits, and for models, several versions are pooled into a single `model_group`. The Rate Limits API, part of the Admin API, makes this structure visible: `/v1/organizations/rate_limits` returns one entry per group at the organization level. This example entry has its top-level `id` omitted:

```json
{
  "type": "rate_limit",
  "group": {
    "type": "model_group",
    "id": "rlg_01Hq7YkP3mZ9dTwRx4cVbN2s",
    "display_name": "Claude Opus 5.5"
  },
  "models": ["claude-opus-5-5", "claude-opus-5-6"],
  "limits": [
    { "type": "requests_per_minute", "value": 4000 },
    { "type": "input_tokens_per_minute", "value": 10000000 },
    { "type": "output_tokens_per_minute", "value": 800000 }
  ]
}
```

In this example, traffic to Claude Opus 5.5 and to Claude Opus 5.6 counts against the same three numbers. The `models` array names every model ID and alias in the group, so searching those arrays answers the question of where a given model string belongs.

Each item under `limits` pairs a limiter name, `type`, with the number configured for it, `value`.

Models are not the only thing grouped. The endpoint covers the Messages API and its supporting resources, so other entries describe the Message Batches API and the web search tool, and their `models` field is `null`. Every entry's `group` object has both `id` and `type`, and the possible values of `type` are those of the `group_type` query parameter, which narrows the list to one kind of group. Limits for other products, Claude Managed Agents among them, are absent from the response.